Parsers written for the Claude API's original streaming format may expect data-only server-sent events (SSE) and a `data: [DONE]` event. Neither expectation fits the format that replaced it: all events in the newer format are named events, and `data: [DONE]` was dropped because it was unnecessary. Both changes were introduced in Claude API version `2023-06-01`, a value sent in the `anthropic-version` request header.